**Pre-selecting a Console organization in Claude Code, and its limits**

Claude Code makes no startup check of the organization behind a saved Claude Console credential, so developers with an existing Console login keep it when login keys are deployed. Two exceptions can block a saved Console API key: a session that selects a cloud provider, and a machine where the gateway sign-in is also required. What an administrator does get for Console is a pre-selected organization on the sign-in page, which is not a restriction. It comes from copying the ID at platform.claude.com/settings/organization and setting that single ID as `forceLoginOrgUUID`.